Before writing any code, a developer at a podcast network sketches a loop to gather every Claude message batch the company has submitted for episode summaries: request a page, save a marker, request the next page, and stop when nothing is left. The Claude API does split list results into pages, since its list methods are paginated. The Anthropic PHP SDK makes that loop unnecessary, though, because each list response comes with an auto-paginating iterator that requests the following pages by itself.

```php
$client = new Client();

$page = $client->beta->messages->batches->list(limit: 20);

foreach ($page->pagingEachItem() as $item) {
    echo $item->id, PHP_EOL;
}
```

The call goes through the SDK's `beta` namespace. As the `foreach` advances, the iterator makes the extra network requests, and the developer never asks for a successive page by hand.